**Q: Claude Code's auto mode flags our routine staging deploys, yet it knows nothing about our risky prod Terraform. Which setting tunes each?**

To loosen the auto mode classifier, add to `autoMode.allow` when it repeatedly flags a routine pattern that the default exceptions don't cover. To tighten it, add to `autoMode.soft_deny` for destructive risks specific to your environment that the defaults miss, or to `autoMode.hard_deny` for actions to block even when the user asks for them. Keep `"$defaults"` in each list so you don't lose built-in rules.

```json
{
  "autoMode": {
    "allow": [
      "$defaults",
      "Deploying to the staging namespace is allowed: staging is isolated from production and resets nightly"
    ],
    "soft_deny": [
      "$defaults",
      "Running terraform apply in infra/terraform/prod/ needs an explicit request: production infrastructure changes go through the review workflow"
    ]
  }
}
```